Moving 25 tokens took the average cost of a run from $4.24 USD down to $0.59 USD in a 20-issue triage job that Anthropic measured on Claude Sonnet 5 with the 5-minute prompt cache, three runs per placement. The tokens were a status line that changes as the job proceeds. At the higher price, it led the system prompt and nothing was read from the cache. At the lower price, it followed the last cache breakpoint, where the cached content stops, at the end of the newest user turn.